To keep secrets from leaking to the model, a scan has to run before content enters the context window of the LLM, the large language model. SonarSource says such a scan covers 450+ secrets patterns and applies automatically to two inputs: each prompt a user types and each file Claude reads. This secrets scanning is part of SonarSource's SonarQube plugin in the Claude plugin marketplace.